A computer science student running a hackathon workshop wants to give attendees working starter code for browser video calls. Some attendees use React, some use Next.js or Vue, and he needs links for all of them.

The video-sdk/web skill in the partner-built Zoom plugin (`anthropics/knowledge-work-plugins`) lists six official sample repositories for the Zoom Video SDK for Web, all under github.com/zoom:

| Type | Repository |
|---|---|
| Web Sample | `videosdk-web-sample` |
| React SDK | `videosdk-react` |
| Next.js | `videosdk-nextjs-quickstart` |
| Vue/Nuxt | `videosdk-vue-nuxt-quickstart` |
| Auth Endpoint | `videosdk-auth-endpoint-sample` |
| UI Toolkit | `videosdk-zoom-ui-toolkit-react-sample` |

Each address is the repository name added to that path, as in https://github.com/zoom/videosdk-web-sample. He can match each attendee to the row for their framework. Attendees will also need Video SDK credentials, which are an SDK Key and Secret from the Zoom Marketplace, and a JWT token, the signature that is generated on the server side.